**Our average time between Claude API calls is shorter than the prompt cache lifetime, so I figure nearly everything hits the cache. Sound right?**

That comparison is a weak estimate, because an average gap ignores burstiness. Requests that arrive in clusters separated by long silences can share an average with evenly spaced traffic and still hit the cache at a different rate. Two methods beat it. With logged timestamps, sort them and count a hit whenever the gap to the previous request is <= the TTL (the entry's time to live), since reads refresh the entry. With only aggregate volume, use the Poisson approximation `1 - e^(-lambda·TTL)`, where lambda is requests per second. Logged `response.usage` data, if you have it, measures the rate outright.